**Which boxes to check when approving the vault credential**

Two items should stay checked on Sentry's approval screen when authorizing the credential for webhook-started sessions: **Inspect Issues & Events** and **Seer**. The login helper adds a check of its own. Of the five scopes on offer it asks for `org:read`, `project:write`, and `event:write`, and a token reporting any other scope is not written to the Anthropic vault. That helper is `sentry-login`, part of the sentry-autofix quickstart in anthropics/claude-quickstarts.